**TTL after a pre-warm: no special treatment**

The TTL, or lifetime of a Claude prompt cache entry, applies to entries written by a `max_tokens: 0` pre-warm request exactly as it does to others. With the default 5-minute cache, a fresh pre-warm request has to go out at least every 5 minutes to keep the prefix warm. Where user requests are separated by longer gaps, the recommended choice is the 1-hour cache duration instead.